**A scheduled task that now waits for approval**

A Claude Code scheduled task that used to run through and now pauses for the user may have relied on a permission rule that is no longer offered on its own. Since the November 13, 2026 release, version 2.1.325, Desktop, IDE and SDK hosts offer a rule by itself only if saving it would really let that command through next time. The option that changed is "Always allow".